Priyanka runs infrastructure for a logistics firm, and a contractor who once handled her company's MCP tunnel credential has just left. She wants the value he saw to stop working for anyone connecting from now on, and she needs a replacement to hand to her own team.

The Claude Admin API has a Rotate Tunnel Token endpoint for this: `POST /v1/organizations/tunnels/{tunnel_id}/rotate_token`. One call invalidates the tunnel's current token for new connections and returns a fresh value. Connections that are already established stay up, so the old value loses its power only at the next connection attempt.

This endpoint is deprecated. It is superseded by `/v1/tunnels` on the Claude API and will be removed after a migration window. Priyanka's existing tooling can still call it during that window, but anything new that she builds belongs on `/v1/tunnels`.